**Q: I'm new to using Claude Code with game engines. How does the Unreal Engine Skills plugin get Claude to follow Unreal's way of doing things?**

The plugin includes a SessionStart hook for this purpose. That hook auto-detects Unreal projects, and the detection includes engine source trees. It then injects context so that Claude defaults to Unreal Engine (UE) conventions. The plugin's claude.com marketplace listing gives three examples of those conventions: UObject patterns, Slate UI and UHT reflection. If your studio has custom workflows, Unreal Engine Skills also supports project-specific Agent Skills that override the defaults. The plugin's main job is controlling Unreal Editor from Claude Code through the Model Context Protocol (MCP).